`nullable` comes from OpenAPI and is not a JSON Schema keyword. Claude Mythos Preview and Claude models numbered 5.5 or lower accept most keywords of this nonstandard kind in a structured outputs schema. The acceptance covers most such keywords, not all of them, and it doesn't carry forward: models later than Claude 5.5 return an error. For that reason, schemas written for the earlier models shouldn't depend on `nullable` or on similar keywords from outside JSON Schema.